**Q: So I switched claude.ai accounts, ran `/remote-control` again in Claude Code, sent one message, and Remote Control shut off a second time! There's a box saying "This session belongs to another account." Did I break something?**

No, that is expected. After you restart Remote Control under a changed account or organization, sending a message can bring up the "This session belongs to another account" dialog, and when it does, Remote Control turns off again. The order matters for recovery: first answer the dialog in your terminal, and after that run `/remote-control` again to turn Remote Control back on.